It is the 28th, and the accounting supervisor at a hotel group wants to use the remaining days of the month so that the first week of the next one is less frantic. The close-management skill in Anthropic's finance plugin calls this phase pre-close, the last 2-3 business days of the month, and lists seven tasks for it.

He sends the close calendar and deadline reminders to all contributors. He confirms cut-off procedures with accounts payable (AP), accounts receivable (AR), payroll and treasury, and verifies that the sub-systems (ERP, payroll, banking) are processing normally. A preliminary bank reconciliation covers all but last-day activity. He also reviews open purchase orders for potential accrual needs, confirms that the payroll processing schedule aligns with the close timeline, and collects information on any known unusual transactions. The final bank reconciliation waits until the first business day after month-end.